**Q: I came across a Code w/ Claude talk titled "Claude & the self-driving company." Is that about autonomous cars or something?**

No, cars aren't the subject. "Claude & the self-driving company" is a session from Code w/ Claude 2026, and the thing described as self-driving in its title is a company. The session's topic is making company operations fully legible to Claude, meaning that Claude can read what is going on across the business. The session's description pairs that goal with a single append-only log of all unstructured activity, and with Claude holding real authority in guiding product roadmaps, project planning and coordination.